Four tool calls go into every answer from a genealogy assistant that searches census, parish and immigration records through the Claude API with `claude-sonnet-5-5`. Its developer sees that the last request costs more in input than the records alone would explain.

The extra input is Claude's own thinking, the reasoning that it returns in `thinking` blocks. A tool loop counts as one assistant turn, however many requests it needs, and a user message carrying tool results continues that turn. Whatever Claude reasoned in earlier requests of the turn stays in the context and is billed as input on the later requests. Every model works this way.

Trimming the blocks is the wrong fix. Dropping only some blocks of a run returns a 400 error, and dropping them all makes Claude lose that reasoning even when no error appears. The assistant message should go back whole.